Controlling how the Claude API reacts to a thinking block that no longer matches its conversation, while also using compaction, takes two beta headers. Compaction needs `compact-2026-09-04`. The mismatch setting, `prefix_mismatch_behavior` inside `thinking.block_binding`, needs `thinking-binding-controls-2026-08-01` on top of it. In the Python SDK, for a model with preserved thinking such as Claude Fable 5.1, these values go to the `betas` and `thinking` arguments of `client.beta.messages.create`:

```python
BETAS = ["compact-2026-09-04", "thinking-binding-controls-2026-08-01"]
THINKING = {
    "type": "adaptive",
    "block_binding": {"prefix_mismatch_behavior": "error"},
}
```